How long should an event agency's registration sync pause when Zoom says it is sending requests too fast? Its developer, Lena, would like to follow Zoom's own figure when one is given.

The common-errors reference in the partner-built Zoom plugin for Claude has an example for this. On a 429, `apiCallWithBackoff` waits the seconds in the `Retry-After` response header, falls back to `Math.pow(2, attempt)` seconds if the header is absent, and retries. With `maxRetries` defaulting to 3, it throws "Max retries exceeded" once attempts run out. Any other response is returned directly.

```javascript
async function apiCallWithBackoff(url, options, maxRetries = 3) {
  for (let attempt = 1; attempt <= maxRetries; attempt++) {
    const response = await fetch(url, options);

    if (response.status === 429) {
      const retryAfter = response.headers.get('Retry-After') || Math.pow(2, attempt);
      console.log(`Rate limited. Retrying after ${retryAfter}s`);
      await sleep(retryAfter * 1000);
      continue;
    }

    return response;
  }

  throw new Error('Max retries exceeded');
}

function sleep(ms) {
  return new Promise(resolve => setTimeout(resolve, ms));
}
```